**Handing the C# client a key or a token**

An application that already holds its Claude API credential can give it straight to the client in the Anthropic C# SDK. A Developer API key is passed like this:

```csharp
using Anthropic;

AnthropicClient client = new() { ApiKey = "my-anthropic-api-key" };
```

An access token goes somewhere else. Tokens, including those obtained through Workload Identity Federation, are assigned to the `AuthToken` property, and Developer API keys are assigned to `ApiKey`.